Social Media & Scheduling - Automations.app is a Claude marketplace plugin whose listing names the formats of social media content it writes. These are captions, threads, scripts for Reels and Shorts, and carousels. For Reels and Shorts, what the listing says the plugin writes is the script.